**Acceptance test plan for enabling Claude Tag read-only mode**

**Goal.** Confirm that our pipeline, the scripts that call the Claude Tag API (beta, Claude Enterprise organizations only), has become the main source of Claude's settings. Read-only mode is the organization setting that makes claude.ai and Slack refuse most manual changes to Claude Tag.

**Preparation.** The pipeline turns Claude off in a test channel.

| Test | Mode | Action | Expected result |
|---|---|---|---|
| 1 | Off | A person turns Claude on in claude.ai | The change stands until the pipeline sets the value again |
| 2 | On | A person repeats the action | claude.ai refuses it |
| 3 | On | An organization owner repeats the action | claude.ai refuses it, as for anyone else |
| 4 | On | The pipeline changes a setting | The endpoint responds as it does with the mode off |

Run the pipeline between tests 1 and 2 so that Claude is off again. Test 4 matters because the setting is labeled **API / Terraform read-only mode**, although it limits people and leaves the API and Terraform alone.

**Further refusals to sample.** Switching Claude on or off is one of five refused kinds of change. The others are changing setting values such as instructions and the model, attaching or detaching Claude Tag Bundles (which grant Claude access to things such as repositories), setting up or removing a channel in claude.ai's administrative settings, and disconnecting a Slack workspace in claude.ai.

**Not failures.** A manual change that succeeds may be an exception in the Claude Tag read-only mode rules, so check there before filing a defect. An owner turning the mode itself off is also expected to succeed.